An incoming demand letter sometimes relates to a dispute that counsel are already tracking, and the connection has to be recorded in two places. The matter's per-matter history file, `history.md`, gets a new event appended, and the matter's `related_matters` entry in the portfolio log, `_log.yaml`, is updated. Claude is directed to make both edits after the user confirms the link. This is the "link to existing matter" path of the `demand-received` skill in the litigation-legal plugin of Anthropic's claude-for-legal repository.